Words appear on screen as they are written in a live sports recap widget, whose OpenAI Python code also caps length and cuts generation at a marker. The team wants to know which of these settings survive a trial with Claude.

In the OpenAI SDK compatibility layer for the Claude API, `model` needs a Claude model name. The fields `max_tokens`, `max_completion_tokens`, `stream`, `stream_options`, and `parallel_tool_calls` are all fully supported. For `stop`, every non-whitespace stop sequence works, so a visible marker such as `END` is covered while a bare newline is outside that guarantee.

```python
response = client.chat.completions.create(
    model="claude-opus-5-6",
    max_tokens=300,
    stream=True,
    stop=["END"],
    messages=[{"role": "user", "content": "Recap the second half."}],
)
```

The `client` is an `OpenAI` instance using a Developer API key from the Claude Console and `base_url="https://api.anthropic.com/v1/"`.